**Turning an `rbac_role_...` ID into a name**

An ID such as `rbac_role_01N2pQrS8tUvWxYz5AbCdEfGh` identifies a role, and its record supplies the readable parts, including `name`, `description`, `created_at` and `updated_at`. With a Compliance Access Key scoped `read:compliance_org_data`, the Claude Compliance API offers two ways to reach that record. For one known ID, use Get Compliance Role. For all roles defined on an organization, paged with the same `limit` and `page` parameters as the organization users endpoint, call `GET /v1/compliance/organizations/{org_uuid}/roles`, which is named List Compliance Roles.